**Q: Our pilot went well, and my boss assumes that moving agentic coding into production is now a quick switch-on. Is that realistic, and what's the payoff for going slower?**

Anthropic does not describe it as quick. In "How to scale agentic coding across your engineering organization," it says the path from pilot to production requires patience and systematic planning. As for the payoff, Anthropic reports that organizations investing in this foundation tend to see three kinds of return: faster development, higher engineer satisfaction, and the capacity to tackle projects that were previously difficult. These are stated as tendencies among organizations that do the groundwork, and they are not promised outcomes for any team that simply turns a tool on.